# Fleets where Claude Code won't merge parent settings

In a Claude apps gateway rollout, administrators normally set `parentSettingsBehavior: "merge"` so that Claude Code honors parent settings, meaning those handed over by a launching app like Claude Desktop. One kind of fleet has no such option, since Claude Code performs no parent-settings merge there. Those are the fleets that receive their managed settings from a `policyHelper`.